Amara, a platform engineer, is inspecting where a session's settings come from inside her Claude Code mod. Three layer names puzzle her, and she is about to write `$.settings.read({ source: 'plugin' })` to look at one of them alone.

Her `settings.read` hook gets `e.layers`, an array of `{ source, settings }` objects available from Claude Code v2.1.304. The `flag` layer contains whatever was passed with `--settings`. The `policy` layer contains managed settings. The `plugin` layer contains settings that enabled plugins supply.

Her planned call is the mistake: `plugin` is only a layer name and can't be passed as a `source` to `$.settings.read`. To see plugin-supplied settings, she looks for that entry in `e.layers`. On a Team or Enterprise login or a managed machine, the built-in guard can skip her hook if she installs the mod herself or loads it with `--plugin-dir`.